**Design doc needs a "known limitations" part for automating Claude Tag Bundle repos. What goes in it?**

Four limits apply when you manage a Claude Tag Bundle's GitHub repositories through the Claude Tag API, which is in beta and for Claude Enterprise organizations only:

1. The write access list and read-only list aren't a full audit. A Bundle with two empty lists can still hold access, such as to a personal account's repositories.
2. The lists can't be locked. People can edit them in claude.ai even when manual changes are limited, and the later change wins.
3. Organizations with restricted changes, including ones that store data outside the US, can't add repositories.
4. Some Bundles change only in claude.ai, so you edit those there instead of through the API.